`<pick-a-strong-server-api-key>` is the sample server API key for self-hosted Claude Managed Agents, and its value is publicly known. Release 0.20.0 doesn't start when it's configured with that string. A deployment that still carries the sample and is upgrading from 0.17.0 or earlier has to replace it with a key of its own as part of the changes made for the upgrade.